A weekly digest for a fitness-studio chain should list the instructors whose link to join Claude lapsed unused. The first version downloads every invitation ever returned and throws most rows away.

The Admin API filters on the server. `GET /v1/organizations/invites` returns a Claude Enterprise organization's invites, most recent first, across three states: `pending`, `accepted` and `expired`. To narrow the list, pass `statuses[]` once for each wanted state. The digest sends `statuses[]=expired`, and adding `statuses[]=pending` would also include people who can still accept.

An unfiltered listing in the Python SDK looks like this:

```python
client = anthropic.Anthropic()

invites = client.organization.invites.list(limit=20)

for invite in invites:
    print(f"{invite.id}: {invite.email} ({invite.status})")
```

The request requires an Enterprise Admin API key with the `read:members` scope. A key with the read-only `read:org_audit` scope can call it too.